**Q: claude-quickstarts, self-hosted sandboxes. `on-work.sh` exits 1 with `carried no per-session secret`. Cause?**

A: The self-hosted environment issued no per-session token. This shows up in the `docker-memory/` and `openshell/` demos in anthropics/claude-quickstarts, where `on-work.sh` is the script the host poller runs for each claimed session. Both demos give the sandbox a per-session token as its credential, so without one the sandbox would have nothing to authenticate with, and the script stops. Memory needs that token as well.

The fix is to use the `docker/` demo on that environment. It is the baseline variant, in which each container runs `ant beta:worker run` with the environment key.